To find out which account an action by Claude in Slack is recorded under, look at which connector it went through. Work belonging to the channel itself remains with the channel's service account. Activity through a connector from someone's own Claude account shows up under that person's account in the log of the tool concerned, just as it would for a direct message. Claude Tag handles logging for personal connectors this way.